Account balances, positions, orders, trades and portfolio history, together with real time market data and finance news, are what a Clear Street user can reach through one Claude marketplace plugin, according to its listing. The listing names that plugin Clear Street MCP and describes it as giving access to the user's Clear Street account information.